`context.uiState` gives a TypeScript action handler in the email-agent demo (anthropics/claude-agent-sdk-demos) access to UI state, where `context` is the handler's `ActionContext` argument. Its `get` method reads the state for a `stateId`, and its `set` method saves it. A handler reads, substitutes a default if nothing came back, modifies the object and then saves. `MyState` below is the state's interface, with `items` and `count`.

```typescript
const stateId = 'my_state';

let state = await context.uiState.get<MyState>(stateId);

if (!state) {
  state = { items: [], count: 0 };
}

state.items.push({ id: `item_${Date.now()}`, name: params.name });
state.count++;

await context.uiState.set(stateId, state);
```